**My integration tests create a few dozen message threads per run. What do I call in teardown to remove them?**

There is nothing to call. Message threads, a beta Messages API feature (header `message-threads-2026-08-12`) that keeps a conversation on the server so that later turns send only new messages, have no API for deleting a thread. Listing and reading are missing too, so a test can't enumerate the threads it created or fetch one to assert on its contents. Cleanup is automatic: the Claude API deletes each thread no more than 1 hour after its last use. If a test needs to check the conversation, check the copy that your client holds.